**Where should document metadata go when using Claude citations?**

*New to the Claude API. Each of my documents comes with a pile of metadata, and I was planning to pack it all into `title`. Is there a better spot?*

Use `context` instead. On a `document` block in the Messages API, `title` has a length limit, which makes `context` the handy place for metadata. It can hold ordinary text or stringified JSON. Claude sees both fields, though citations (pointers to the passages that back a claim) never draw on them.

```python
import json

document = {
    "type": "document",
    "source": {
        "type": "text",
        "media_type": "text/plain",
        "data": "The grass is green. The sky is blue.",
    },
    "title": "My Document",
    "context": json.dumps({"author": "A. Smith", "category": "nature"}),
    "citations": {"enabled": True},
}
```

This Python snippet keeps the title short and serializes the metadata into a string.